What actually happens when the service starts up? A new hire on a film festival's submission-synopsis tool wants the sequence, having heard only that the tool proves who it is to the Claude API through SPIRE.

The mechanism is Workload Identity Federation (WIF) with SPIFFE, and two things are set up beforehand on the Anthropic side. The trust domain's OIDC discovery URL is registered as a federation issuer, and a federation rule is written to match the tool's SPIFFE ID, its `spiffe://<trust-domain>/<path>` URI.

At runtime, the tool asks the SPIFFE Workload API for a JWT-SVID with the audience `https://api.anthropic.com`. SPIRE issues it on demand. The result is an ordinary signed JSON Web Token whose `sub` is the SPIFFE ID. The tool then presents that JWT-SVID to Anthropic's token-exchange endpoint.